**Q: Claude apps gateway is not on AKS, ACI or App Service. How do I authenticate to Microsoft Foundry with a key, and any YAML gotchas?**

On other hosts, a `foundry` upstream can use an API key read from an environment variable. The gotcha is quoting: when a `${…}` reference appears inside `{ }` in `gateway.yaml`, wrap it in quotes.

```yaml
upstreams:
  - provider: foundry
    resource: example-foundry
    auth: { api_key: "${FOUNDRY_API_KEY}" }
```

The gateway resolves `${FOUNDRY_API_KEY}` at boot and fails to boot if the variable is undefined. Keep in mind that Microsoft Foundry API keys are project-wide and don't rotate automatically.